`ANTHROPIC_BASE_URL` sends Claude Code's model requests to an organization's LLM gateway. Every rollout includes it, unless a provider-specific base URL such as `ANTHROPIC_BEDROCK_BASE_URL` is used. Alongside the address, each developer machine needs a credential, and most rollouts require nothing beyond those two. An administrator can distribute them centrally through managed settings or give developers the values to set themselves. The set of variables is identical on both paths.